`session.status_terminated` is one of only two events that end a turn in Claude Managed Agents (beta). The other is `session.status_idle`, and it ends the turn only when `event.stop_reason.type` is something other than `requires_action`. A TypeScript client that has read neither event still has a turn in progress, whatever happened to its connection. If the server-sent events (SSE) stream throws, or closes with no error first, the client reconnects and keeps reading.

```typescript
case "session.status_idle":
  if (event.stop_reason.type !== "requires_action") break loop;
  break;
case "session.status_terminated":
  break loop;
```